Checking factual statements in marketing content requires material to check them against, and in Anthropic's marketing legal review Slack channel three resources are available: the company Slack, an internal knowledge index and the public web. Access to these lets the channel's first reviewer help with fact-checking in addition to catching issues for legal, unsubstantiated marketing claims being one example. That reviewer is Claude Tag, according to Anthropic's August 28, 2026 post.